**Trading latency and tokens for accuracy on fine image detail**

Slower responses and greater token consumption are the price of better answers when a question hinges on something small in an image. The extra time arises because the model is called again after each magnified crop, and the extra tokens arise because each crop is another image for Claude to process. An exchange with two successive crops pays both costs twice. This is the stated trade-off of the Claude Cookbook's zoom-tool pattern.